**Claude Code's loopback redirect**

Claude Code is a native OAuth client. When it signs a user in to a remote MCP server, it uses a loopback redirect as defined in RFC 8252, meaning a redirect URI that points back to the user's own machine. The port is ephemeral and differs between sessions. One session might send:

```text
http://localhost:3118/callback
```

The connector's authorization server therefore has to accept a loopback redirect whatever its port number.